"Requestor" in the Model Context Protocol (MCP) proposal SEP-1686 (created 2025-10-20) means the party that sends a request and augments it with a task, a durable state machine tracking the request's execution. The role is not tied to one side: a client or a server can fill it, depending on the direction of communication. The requestor also generates the task ID, the value that uniquely identifies each task. SEP-1686 documents the experimental tasks feature of the `2025-11-25` specification as a historical record and omits later changes.